The Compliance API Activity Feed is where a Claude Enterprise organization queries the events that the Plugins API emits, such as `claude_plugin_created` and `claude_plugin_served_version_updated`. Writes made through the Plugins API are attributed there to the API key as an `api_actor`, and a write that changes no field or setting records nothing. Usage figures come from elsewhere: reporting on which plugins and skills members use, and how often, belongs to the Analytics APIs.